**Q: We pushed our Claude for Government device policy to a test laptop. How can I tell from Claude Desktop itself that the policy took hold?**

Look at the sign-in screen first. On a correctly managed device, Claude Desktop offers **Sign in with your organization** and hides the claude.ai option. A fresh install connects to claude.ai by default, so if that option still shows, the device doesn't look correctly managed yet.

For a closer check, generate a diagnostic report from the Help menu in Claude Desktop. The report shows the configuration that the app loaded, which you can compare with the values you delivered from your management system.